A developer maintains a Go service where Claude Managed Agents (beta) drafts purchase orders and a manager approves tool use. After the move to Go SDK v2 for Claude API version `2026-10-21`, the call that builds the approval event passes one argument more than the constructor accepts.

The extra argument is `type_`. In v2, required fields with only one possible value are constants that marshal as that value when left out, so five constructors for unions (types holding one of several variants) no longer take it:

* `BetaManagedAgentsEventParamsOfUserToolConfirmation`
* `BetaManagedAgentsEventParamsOfUserDefineOutcome`
* `BetaManagedAgentsDeploymentInitialEventParamsOfUserDefineOutcome`
* `BetaManagedAgentsMultiagentRosterEntryParamsOfBetaManagedAgentsAgents`
* `BetaManagedAgentsMultiagentRosterEntryParamsOfBetaManagedAgentsAdvisors`

Delete the `type_` argument from each call. The last two names also depend on the release: in the latest version of the Go SDK they end in `Agent` and `Advisor`, without the final `s`.